Giving half of a two-part answer was not enough to pass. When a reference listed two methods of specifying API parameters and the generated reply covered only one (extra arguments like `max_tokens`, with no mention of `api_key`), the reply was marked incorrect for missing critical information. This verdict came from Claude 3.5 Sonnet, the judge model that compared generated replies with reference answers in the recorded end-to-end evaluation of the Claude Cookbook's retrieval augmented generation (RAG) guide, published July 2, 2024.